**Picking a conversation back up after a fallback model answered**

When server-side fallback hands a turn of a Claude API message thread (beta) to another model, the answer is worth keeping but the thread can't be continued from it. Resend everything: the earlier conversation, the fallback model's answer, and your next message, marked with `"thread": {"type": "create"}`. Apply the same stop reason and `usage.iterations` checks to what comes back, and resume continue requests from the new `id` when no `fallback_message` entry appears. The restart request must still carry the beta header `server-side-fallback-2026-07-01`.